**Preparing the environment before CMEK calls**

To have the SDK or the `ant` CLI authenticate with your `org:admin` access token while creating, validating, or attaching a customer-managed encryption key (CMEK) on Claude Platform, two environment changes are needed. Place the token in `ANTHROPIC_AUTH_TOKEN`. Then unset `ANTHROPIC_API_KEY`, because with both present the API key is what gets sent. The Python client for these Admin API calls is then built with no arguments:

```python
client = anthropic.Anthropic()
```